**Pre-flight checklist: betas, platform and mismatch setting**

Run through this list before promising fixes in a preserved-thinking migration on the Claude API. It applies to models that verify each thinking block against the earlier conversation, including Claude Fable 5.1 and Sonnet 5.5+.

1. **Confirm your platform.** The opt-in controls for preserved thinking are made available platform by platform. Check the one your traffic really uses before designing around a control.
2. **Note which betas you can use.** Two affect the plan. `compact-2026-09-04` enables on-demand compaction, and `inline-tools-2026-09-15` lets you define a tool inside a message.
3. **Mark the edits that depend on them.** Without the compaction beta, keep-tail or background compaction has no natural append-only form. Without the inline-tools beta, the same is true of a same-name tool definition change or a connector that re-lists its tools.
4. **Sort every cause into one of two places in the report.** A cause that can become append-only turns into a numbered diff under "Changes". One that cannot goes under "Causes measured and decided", with the measurement, the price of living with it and the setting selected.
5. **Look up the check's result for your model.** The prefix check involves `prefix_mismatch_behavior` and `input_transformations`, and its outcome is documented separately per model.
6. **Set the behavior explicitly.** Choose `"error"`, which fails the request, or `"drop_block"`, a stopgap that degrades and keeps serving. An unset field can mean the check is recorded and not applied. Keep `"error"` out of production while a measured cause remains unfixed, and log `input_transformations` or the 400s in either case.